**My MCP server needs an app-specific error, something like "report still generating". What number can I safely pick?**

Choose an integer outside the JSON-RPC reserved range, `-32768` to `-32000`. Under Model Context Protocol (MCP) specification version 2026-07-28, new error codes for purposes the specification doesn't define SHOULD be allocated outside that range, and all remaining integers are available for application-defined errors. For example:

```json
{
  "jsonrpc": "2.0",
  "id": 12,
  "error": { "code": 1001, "message": "Report still generating" }
}
```

Here `1001` is a number chosen by the application, with no MCP meaning. Inside the reserved range, new codes MUST NOT be allocated in the legacy `-32000` to `-32019` block, and `-32020` to `-32099` is defined exclusively by the MCP specification.